**Q: Say Claude Fable 5.1 finds a slow query while adding my feature. Under Anthropic's scope prompt, does it optimize it or not?**

It depends on whether your feature needs the change. The scope prompt is an instruction that keeps Claude Fable 5.1's changes to what the task requests, and it opens with this rule:

```text
If, while working or testing, you find a pre-existing bug, a performance concern, or behavior the task doesn't mention, don't fix, optimize or extend it in this change unless the requested behavior cannot work without it; report it as a follow-up in your summary.
```

A slow query that doesn't stop the feature from working stays untouched and shows up in the summary as a follow-up. If the requested behavior can't work without the change, the exception permits it. The rule restricts extras only, so everything the task asks for must still be implemented in full.